Does an application have to give up streaming to get refused Claude API requests retried on another model? It doesn't: the retry after a safety classifier refusal is available for streamed responses as well as complete ones. With structured outputs, a refusal partway through a stream can leave unfinished JSON ahead of the `fallback` block, so the application should read the last `text` block. The feature is server-side fallback, currently in beta and requested with the `fallbacks` field.